**Planning around slow tools: what to rule out first**

Before designing an agent that reports slow tool outcomes later, check whether it depends on batches or on compacting history at a moment it chooses. Neither fits. Inside a batch, merely declaring the wait tool or setting `status` on a `tool_result` makes that request finish as `errored`. Setting `compaction` fails with a 400 error once the history carries a `"running"` result or a result sent later for the same call, and finished calls don't lift the restriction. Both limits belong to async tools on the Claude Messages API.